**What is the sox-testing skill, and can I file its output straight into our audit documentation?**

No, a qualified person needs to look at it first. The sox-testing skill belongs to the Finance & Accounting plugin in Anthropic's GitHub repository anthropics/knowledge-work-plugins. It generates sample selections, creates testing workpapers, documents control assessments and supplies testing templates for SOX 404 internal controls over financial reporting.

The skill carries its own warning: it assists with SOX compliance workflows but does not provide audit or legal advice. It also says that all testing workpapers and assessments should be reviewed by qualified financial professionals before they are used in audit documentation.